# Choosing a shape for `mcpServers` in a Claude Code plugin

A Claude Code plugin declares its MCP (Model Context Protocol) servers through the `mcpServers` key of `plugin.json`. The right value depends on where the server's configuration lives.

**The config belongs in the manifest.** Write an inline map. Each key is a server name and each value is that server's config:

```json
{
  "mcpServers": {
    "deploy-api": { "command": "node", "args": ["${CLAUDE_PLUGIN_ROOT}/server.js"] }
  }
}
```

**The config belongs in its own file.** Give a `.json` path such as `"./mcp/servers.json"`. Claude Code reads that file as an `mcpServers` map.

**The server is packaged as an MCP bundle inside the plugin.** Point to it with a path such as `"./bundle.mcpb"`. Claude Code extracts it into `mcpb/` under the plugins root and reads the server config it contains.

**The bundle is hosted on the web.** Use an `https://` URL such as `"https://example.com/server.mcpb"`. Claude Code downloads the bundle first, and extraction and reading then proceed as for a local bundle.

For either kind of bundle reference, the extension has to be `.mcpb` or `.dxt`. Validation rejects every other ending.

**Several of these apply.** Mix the shapes in an array:

```json
{
  "mcpServers": [
    "./mcp/servers.json",
    "./bundle.mcpb",
    { "deploy-api": { "command": "node", "args": ["${CLAUDE_PLUGIN_ROOT}/server.js"] } }
  ]
}
```

Position in the array matters when names collide. Claude Code loads the plugin root's `.mcp.json` before anything in the manifest, then takes the declared shapes one after another, and the last definition of a name replaces the earlier ones. In this array, the inline `deploy-api` replaces a server of the same name from `.mcp.json`, `servers.json` or the bundle.